**How can I tell whether a low agent eval score comes from the Claude model or from my own agent loop?**

Vary one layer while holding the other fixed, where that's practical. The scaffold is the code and configuration around the model, and its limitations look like capability gaps from outside. Typical ones are a missing tool, a tight step budget, a retry policy that gives up early, and a template that drops context. Keep the model the same and change the scaffold, for example by loosening the step budget, then compare scores. The reverse works too: keep the scaffold and swap the model. Either comparison helps attribute the result to the right layer.